**If I can report a seller to the marketplace, am I right that the ip-legal cease-desist skill still wants me to send the letter too?**

Yes, for marketplace-based conduct it recommends filing both. According to the cease-desist skill in Anthropic's claude-for-legal repository, a marketplace takedown often resolves in days, while a cease-and-desist letter (C&D) gives the infringer time to sell through inventory during negotiation. The two paths are not mutually exclusive. The C&D covers off-platform conduct that the platform report cannot reach: a DTC (direct-to-consumer) site, wholesale, social media and physical retail. The internal pre-send brief should record whether the parallel takedown has been filed, is queued, or is declined, and why it was declined.